Priya leads a small backend team, and a colleague has asked everyone to install a plugin called `formatter` in Claude Code. Before she agrees, she wants two answers without opening the plugin's folders one by one: what the plugin actually contains, and how many tokens it will cost her.

The shell command `claude plugin details <name>` answers both questions. It shows the plugin's component inventory, meaning the pieces the plugin contributes, together with its projected token cost. Priya runs it from her terminal, outside any Claude Code session, once the plugin is installed:

```bash
claude plugin details formatter
```

The `<name>` argument takes either a plain plugin `name` or the qualified form `name@marketplace`. If two marketplaces offer a plugin with the same name, Priya should use the qualified form:

```bash
claude plugin details formatter@my-marketplace
```